Pulling links out of answer text with a regular expression is how a stargazing events app builds its source list, and the pattern keeps missing some.

No scraping is needed with the web search tool in the Claude Messages API, where citations are always enabled. They arrive as a `citations` array on Claude's `text` blocks:

```json
{
  "type": "text",
  "text": "The shower is best seen after midnight",
  "citations": [
    {
      "type": "web_search_result_location",
      "url": "https://example.com/meteors",
      "title": "Meteor shower guide",
      "encrypted_index": "Eo8BCioIAhgB...",
      "cited_text": "Viewing is best after midnight..."
    }
  ]
}
```

`url` and `title` identify the cited source, and `cited_text` quotes up to 150 characters of it. Those three fields don't count toward input or output token usage. `encrypted_index`, shortened above, is a reference that must be passed back in multi-turn conversations. Web search in Claude Managed Agents comes without `citations`.